**How heavily does Klaviyo use Claude artifacts?**

According to Anthropic's announcement of the Explore page on December 9, 2026, Klaviyo's teams had made more than 7,000 artifacts that year. An artifact is something a person makes by describing it to Claude. Klaviyo's included dashboards for tracking Black Friday and Cyber Monday metrics, internal calculators, and playbooks for handling customer escalations. Explore is the page in the Claude apps where people find artifacts that coworkers have shared, then use them or make their own versions.